**Which well-known suffix MCP uses to discover authorization server metadata**

For discovering the metadata of an authorization server, the Model Context Protocol (MCP) relies on a well-known URI suffix. SEP-2351, part of the specification revision dated 2026-07-28, stated which one applies: the default that RFC 8414 gives in section 3.1. The suffix is written `oauth-authorization-server`.